**Windsor.ai for Shopping Feeds: six skills, right? Which ones?**

Six is right. The Windsor.ai for Shopping Feeds plugin for Claude lists these skills:

- `facebook-ads`
- `google-ads`
- `google-analytics-4`
- `google-merchant-center`
- `google-search-console`
- `microsoft-ads`

Each one is named after the platform it works with through Windsor.ai. The three ad skills are described as analyzing and managing their platforms, `google-merchant-center` as analyzing and updating products, and the Google Analytics 4 and Google Search Console skills as analyzing data.